**When broken syntax costs more than a mediocre answer**

Wen's team feeds JSON generated through the Claude API straight into a build system, where one malformed file halts everything. Their prompt evaluation treats a parse failure and a weak answer as equally important, which doesn't match the team's priorities.

In code-based grading, the simple combined score averages the model grader's score for content quality and the code grader's score for technical correctness:

```python
score = (model_score + syntax_score) / 2
```

That average gives both equal weight, and the weights can be adjusted according to what matters more for the use case. Wen picks her own split in Python, favoring syntax:

```python
score = 0.3 * model_score + 0.7 * syntax_score
```

The 0.3 and 0.7 are her team's choice, not fixed values. A team that cared more about how accurately the code answers the task could lean toward `model_score`.